An engineering manager at a telehealth scheduling company has a proposal on her desk: rework the internal coding agent so that Claude Fable 5.1, the lead agent, keeps going while its subagents (helper agents doing delegated pieces) are busy. She worries that faster jobs will mean a larger bill or sloppier code.

For coding tasks with Claude Fable 5.1, the reported trade is favorable. Letting the lead continue while subagents run brings down the average time to completion, while quality, token usage, and cost stay similar. So the gain to expect is speed, and she should not budget for a cost saving either. The improvement is an average: Claude Fable 5.1 still often waits for its subagents, and the saved time comes from the runs in which it carries on with other work.